**What do people build as custom artifacts?**

*Question:* I run communications for a small team. I keep hearing about custom artifacts in Claude, but I can't picture what I'd make. Any concrete ideas?

*Answer:* A custom artifact is an interactive page Claude builds from scratch for your request, and three kinds of project show the range. A reviewer or checker could be a submission portal where Claude checks each draft against your voice and writing standards. A content tool could be a page where Claude transforms your update for different channels. For analysis and decision support, you give Claude your context, such as your files, and see your options laid out side by side. These examples combine saved entries (which need a paid plan), files, and Claude in different ways.